**Q: Command for the memo skill in the legal-clinic plugin? Any arguments?**

Type this:

```
/legal-clinic:memo
```

It starts the `memo` skill from Claude for Law School Clinics, the legal-clinic plugin in Anthropic's anthropics/claude-for-legal repository, which scaffolds a case analysis memo in IRAC format (Issue, Rule, Application, Conclusion). The command accepts one optional argument that names a specific issue to focus on; the skill's argument hint reads `[optional: specific issue to focus]`. A student can therefore run the command bare, or add the issue they want the memo to concentrate on.